Amara, who maintains a library system's cataloging agent, is puzzled. She registered 200 tools, yet almost none of their definitions appear in the context when a session starts, and she wonders how the agent will ever find the one for interlibrary loans.

This is tool search in the Claude Agent SDK working as designed. While it is active, the SDK withholds tool definitions from the context window and gives the agent a summary of the available tools instead. When a task requires a capability that isn't loaded yet, the agent runs a search, and by default up to five of the most relevant tools are loaded into context.

Amara doesn't need to change anything, since tool search is on by default where the model and platform support it. The search matches queries against tool names and descriptions, so specific wording in her loan tool's description helps it surface.